An `sshHostAllowlist` entry can't be limited to jump-host use. The key, part of Claude Code's managed settings, lists the hosts that Claude Desktop may connect to over SSH, and users can start a session on any host in it. Adding `bastion.example.com` so that connections can pass through it also lets users run Claude Code sessions on that machine. An admin should list only jump hosts that users may run sessions on too.